# Worked Example: Configuring a Python Client for Claude Skills

**Task.** A developer following Anthropic's Claude Skills Cookbook wants to understand how the API client is prepared for Skills, the packages of instructions, executable code and resources that equip Claude for specific tasks.

**Given.** The developer meets the cookbook's prerequisites: Python 3.8 or higher, Jupyter Notebook or JupyterLab, and an Anthropic API key obtained from console.anthropic.com.

**Identify the headers.** The cookbook states that Skills require specific beta headers, and it lists three:

| Header value | Purpose given by the cookbook |
|---|---|
| `code-execution-2025-08-25` | Enables code execution for Skills |
| `files-api-2025-04-14` | Required for downloading generated files |
| `skills-2025-10-02` | Enables the Skills feature |

**Build the client.** All three values travel together in a single `anthropic-beta` entry, joined by commas, inside the `default_headers` argument of the `Anthropic` constructor.

```python
from anthropic import Anthropic

client = Anthropic(
    api_key="your-api-key",
    default_headers={
        "anthropic-beta": "code-execution-2025-08-25,files-api-2025-04-14,skills-2025-10-02"
    }
)
```

**Check the result.** The dictionary has one key, `anthropic-beta`, and one string value. Reading that string from left to right gives the code execution header, the Files API header and the Skills header. The text `"your-api-key"` is a placeholder for the developer's own key.

**When the code is needed.** Anyone working inside the cookbook's notebooks does not have to write this by hand, because the notebooks handle the headers automatically. The cookbook shows the snippet to explain what is happening behind the scenes.